After your certificate authority (CA) uploads successfully to a Claude Enterprise MCP tunnel, one step is still open: checking each server certificate that you issue from that CA. Acceptance at upload is not proof of full compliance. An intermediate CA shows the gap, since it uploads with no error even though it is the wrong type of CA. The rules to check against are the MCP tunnel certificate requirements, which apply whenever the certificates are your own.